Kwame manages vendor relationships for an online furniture retailer. The company already has accounts with several AI providers, among them an organization on the Claude Platform. The engineers now want a routing service in front of their models, and Kwame asks whether adopting one means abandoning the accounts he has set up.

With Ramp Router, an AI router that reaches leading models through one endpoint, the company may be able to keep them. Its Claude Marketplace listing includes "Bring your provider accounts": a business can connect eligible accounts to Router through supported connections, and the listing names the customer's Claude Platform organization as one of them. Two conditions apply. The account must be eligible, and the connection must be one that Ramp Router supports. Kwame goes through the retailer's accounts one by one against both conditions, starting with the Claude Platform organization.